The 3D Print Designer plugin in the Claude marketplace, which turns a description of a part into an STL or 3MF file, includes two components. The first is Pagespool for OpenSCAD, which connects to `api.pagespool.com`. The second is named `3d-print-designer` and is used when someone describes a functional part for a 3D printer.